**Q: As I understand it, `/customer-research` in Anthropic's customer-support plugin is only for answering questions that customers send in. Correct?**

No, that is one of four research types. In the first step of its workflow, the skill has Claude identify which type is needed:

- **Customer question:** something a customer asked that needs an answer, such as "Does our product support SSO with Okta?"
- **Issue investigation:** background on a reported problem, such as whether a bug was reported before and what the known workaround is.
- **Account context:** history with a specific customer, such as "What did we tell Acme Corp last time they asked about this?"
- **Topic research:** a general topic relevant to support work, such as "Best practices for webhook retry logic."